The Ex Parte connector, offered in the Claude marketplace to Ex Parte Enterprise users, covers three research activities. Users can find U.S. patent-litigation cases, patents and reexaminations. They can explore parties, attorneys, law firms and judges. They can also inspect case dockets. All of this happens in Claude, provided MCP is enabled for the account, and record permissions apply.